**Q: When the /claim-chart skill builds a patent infringement chart, will it tell me whether the defendant induced infringement or acted willfully?**

No. In infringement mode, Step 5 of the `/claim-chart` skill, part of the litigation-legal plugin in Anthropic's claude-for-legal repository, gives Claude the instruction "Flag, don't opine." Four issues get that treatment. The first is induced infringement under §271(b). The second is contributory infringement under §271(c), which concerns a component especially made for infringing use. The third is divided or joint infringement under §271(a), and the fourth is willfulness. Claude is directed to raise each issue for the attorney's attention rather than conclude whether it is established. Step 5 applies only to infringement charts.